**Q: I have a stack of bills to close in TRES. I figure each new match repeats the whole setup, including the ERP check. Is that how it goes?**

No, the ERP check happens only once per session. The `tres-invoice-bill-matching` skill in the TRES Finance plugin for Claude Code works as a loop: after a successful match it asks "Match another?" and restarts from Step 2, where you identify the next transaction hash or invoice/bill ID. Step 1, which verifies the connected ERP (your accounting system), is not repeated. The skill tells Claude to cache the chosen ERP's `id`, `integratedApp` and `companyName` so that later steps and each pass of the loop can reuse them.